The Claude API's Add Workspace To Service Account endpoint, `POST /v1/organizations/service_accounts/{service_account_id}/workspaces`, takes these inputs:

- Path parameter `service_account_id` (string): the ID of the service account.
- Header `anthropic-version` (optional string).
- Body parameter `workspace_id` (string): the tagged ID of the workspace to add the service account to.
- Body parameter `workspace_role`: the role to assign to the service account in that workspace.